**Keeping web tools and fast mode behind your own gateway**

To retain web search, web fetch, and default fast mode acceptance while self-hosted Claude Managed Agents calls models through your own gateway, one setting matters most. Under the wrong value, agents lose `web_search` and `web_fetch` silently, and fast mode stays off until a model that the provider serves fast has `fast_supported` set to `true`. No value restores async tools: sessions must be created without `async_tools` (Java and PHP `asyncTools`, C# and Go `AsyncTools`). The deciding setting is the `format` of the `gateway` inference provider, and the value that keeps these features is `anthropic-messages`.